# Porting Log: From a Claude API Request Body to a Terraform Agent

A developer had created a Claude Managed Agents agent through the Claude API and wanted to define a similar one in Terraform, this time for Claude Managed Agents on Amazon Bedrock. These are the notes from that port, made with the beta `anthropics/anthropic` provider.

**The pasted body was discarded.** The first draft reused the JSON request body as resource arguments. Provider resources can have different shapes from API requests, so the draft was rewritten from the resource's page on the Terraform Registry. The same pages are in `docs/resources/` of the `anthropics/terraform-provider-anthropic` repository, and `examples/` there holds working configurations.

**Tools changed shape.** In the provider, the tool type is the key of each entry in an agent's `tools`:

```hcl
{ agent_toolset_20260401 = {} }
```

The agent also had to use a memory store. On Amazon Bedrock that takes one more entry in `tools`:

```hcl
{ memory_toolset_20261030 = {} }
```

**The model value changed.** On Amazon Bedrock an agent's model is an inference profile ID, so the developer used `us.anthropic.claude-sonnet-5-5`.

**The provider block lost `organization_id`.** Bedrock needs three arguments, here fed by declared variables:

```hcl
provider "anthropic" {
  platform       = "bedrock"
  aws_region     = var.aws_region
  aws_account_id = var.aws_account_id
}
```

**Types were checked last.** With `platform = "bedrock"`, a configuration may use only the provider's Amazon Bedrock types, so each one in the draft was compared against that set.